**Changing or hiding Claude's displayed text with a hook**

Altering how the assistant's messages appear in Claude Code, or concealing their text, became a job that hooks could handle as of May 27, 2026. Version 2.1.152 introduced an event that let a hook transform or hide assistant message text at the point of display. That hook event is named `MessageDisplay`.